**Can a project or plugin re-enable a check the user turned off?**

Suppose a developer has turned off server-side checking for Claude Code from outside a project, then opens a project whose settings files, or a plugin, try to turn it on again. That attempt stopped working on November 6, 2026, with Claude Code version 2.1.319. The rule covers the server-side check in auto mode, and it applies when the switch-off was made outside the project.